`--civil` is the mode of the litigation-legal plugin's `/claim-chart` skill that produces a civil element chart. In this mode, two inputs are required: the cause of action (or defense) and the side. Anthropic's instructions for the skill tell Claude to consult `references/element-templates.md`, a file in the skill directory, for the baseline list of elements. Claude is then to confirm the controlling pattern instruction or statute with the user before any mapping begins.